Higher job satisfaction followed when team members learned new skills and began contributing more directly to building the product. That finding concerns Gumroad, the remote-first e-commerce platform for digital creators, after it adopted Claude. Anthropic reported it in its customer case study on the company as an impact separate from the productivity gains Gumroad measured.